An agent with custom tools has to repeat a cycle: send a request to the Claude API, check whether Claude asked for a tool, run the matching function, and return the result. That cycle continues until a response arrives with no further tool calls. Developers who would prefer not to code it by hand can use the Claude SDK's tool runner, a beta feature that performs every one of these steps automatically.